Embedded `resource` is the MCP (Model Context Protocol) tool content type that inlines the full content directly in the tool result. As shown in the tool-design reference of the `build-mcp-server` skill (`mcp-server-dev` plugin, anthropics/claude-plugins-official), it wraps a nested `resource` object holding a `uri`, a `mimeType`, and the content itself as either `text` or `blob`.

```
{ type: "resource", resource: { uri, text|blob, mimeType } }
```